**I'm new to this and assumed the Amazon Ads by Markifact plugin only sets up campaigns. Would I have to look elsewhere for reports?**

Reporting is part of what the plugin offers, so that assumption is too narrow. Amazon Ads by Markifact is a plugin in the Claude marketplace, and its listing says that Markifact's Amazon Ads MCP "runs ACoS and search term reports." Those are the two report types that the listing names: ACoS reports and search term reports. They sit alongside the campaign building and the management of budgets, bids, keywords and targets that the same listing describes, which fits its summary of the plugin as a way to create, manage and report on Amazon Ads in Claude.